While waiting at the dentist, Dmitri reads a report about a login bug and wants Claude to start planning the fix on his home computer right away. All he has with him is his phone.

Remote Control fits, since it connects the Claude mobile app or claude.ai/code to the Claude Code session running on his machine. From mobile and web, `/plan` and `/subtask` work when the task is passed as an argument, so he writes the task on the same line as the command:

```text
/plan fix the auth bug
```

`/subtask` is used the same way, with its task after the command name. Two conditions apply to both commands from mobile and web: they work from Claude Code v2.1.345, and feature-flag fetching must be on.